Prefill means ending the conversation sent to the Messages API with an assistant turn that already holds the start of the answer. Claude Sonnet 5.6 doesn't permit it. If the last entry in `messages` (`Messages` in the C# and Go SDKs) is a prefilled assistant turn, the request can be rejected with a 400 error. Code migrating to Claude Sonnet 5.6 should drop that trailing assistant entry.